**Approving file exchange when no lifetime is configured**

A bookkeeper named Tomás wants his Monday morning job to upload an invoice spreadsheet while he commutes. The job is a scheduled task in Claude Desktop on 3P (19.56994.0 or later). It uploads to a managed MCP server, a connector that his administrator deployed, and she has left `mcpScheduledTaskApprovalLifetimeDays` unset.

With that key not set, Tomás opens a task or a local Code session, asks Claude to send a file to that server, and approves when asked. That approval lets the scheduled task send files to the server on its own. Saving files from the server needs a separate approval.

One setting defeats this approach. If the administrator has set `mcpPersistentAlwaysAllowEnabled` to `false`, the approval ends with the session in which Tomás gave it, and runs that nobody attends exchange no files.